**Platform engineer here. One team uses Grafana Cloud, another uses Pydantic Logfire, and both call Claude. Must I force them onto one tool for tracing support?**

Not for the sake of support, since each is an Anthropic partner to which Claude OpenTelemetry traces can be sent. Grafana Cloud is a fully managed open observability platform. Pydantic Logfire offers production-grade AI and general observability. The Claude API and the Anthropic SDK trace Messages API requests, tool uses and Managed Agents sessions with OpenTelemetry, a vendor-neutral standard, and the point is that you view those traces in the observability platform you already have. The same holds for a third team on a non-partner tool, provided that its tool accepts the OpenTelemetry Protocol (OTLP).